**Choosing a strategy for a photo-heavy chat**

A home-repair assistant receives many photos per conversation, and its developer wants neither pictures nor earlier reasoning to disappear. On Claude API models with preserved thinking (Sonnet 5.5+ included), removing a sent image is an edit that invalidates later `thinking` blocks. The only lossless route is shrinking each photo before its first request so that all of them can stay, which is downscaling at ingestion. Delivering tool-produced images in `tool_result` comes next in preference, and a client-side cap is the fallback when unavoidable.